Only the text blocks matter when a program wants the written part of a reply from the Claude Message Batches API. With the Anthropic C# SDK, getting them takes three moves on a succeeded result `ok`, the `out` variable of `item.Result.TryPickSucceeded`: unwrap every content block to its `Value`, discard whatever is not a `TextBlock`, and read `Text` from what remains. With `System.Linq` imported, the first two moves are a `Select` followed by `OfType<TextBlock>()`:

```csharp
var textBlocks = ok.Message.Content.Select(b => b.Value).OfType<TextBlock>();
foreach (var block in textBlocks)
{
    Console.WriteLine($"{item.CustomID}: {block.Text}");
}
```